**Writing an update policy for a sailing-weather service**

A two-person team that turns marine forecasts into plain-language briefings is drafting its dependency rules. The draft says that only a change in the first number of a version needs review.

For the Anthropic TypeScript SDK (`@anthropic-ai/sdk`), that rule is slightly too loose. The package generally follows SemVer, the semantic versioning convention, and backward compatibility is taken seriously. Even so, three kinds of backward-incompatible change may arrive in a minor version:

1. A change that affects only static types and does not break runtime behavior.
2. A change to library internals that are technically public but are not intended or documented for external use.
3. A change that is not expected to affect the vast majority of users in practice.

The team can amend its draft to run the type checker and tests on minor upgrades, and to avoid importing undocumented internals.